The `expansion-kickoff` skill in Anthropic's employment-legal plugin, from the claude-for-legal repository, checks whether a tracker file for the country already exists at `~/.claude/plugins/config/claude-for-legal/employment-legal/expansion-[slug].yaml`. If one does, the skill tells Claude to flag it with this message: "An expansion tracker for [country] already exists. Use `/employment-legal:expansion-update [country]` to update it, or confirm you want to start over."